**I need a test fixture for the response to a `max_tokens: 0` cache pre-warm call on the Claude Messages API. What shape should I mock?**

Mock an ordinary `message` object. A pre-warm request only fills the prompt cache, so `content` is empty, `stop_reason` is `"max_tokens"`, and `usage` is fully populated with zero output tokens. In this example `usage` also breaks cache writes down by lifetime (TTL) and repeats the counts in a single `iterations` entry:

```json
{
  "id": "msg_01XFDUDYJgAACzvnptvVoYEL",
  "type": "message",
  "role": "assistant",
  "content": [],
  "model": "claude-opus-5-6",
  "stop_reason": "max_tokens",
  "stop_sequence": null,
  "usage": {
    "input_tokens": 8,
    "cache_creation_input_tokens": 5120,
    "cache_read_input_tokens": 0,
    "cache_creation": {
      "ephemeral_5m_input_tokens": 5120,
      "ephemeral_1h_input_tokens": 0
    },
    "iterations": [
      {
        "input_tokens": 8,
        "output_tokens": 0,
        "cache_read_input_tokens": 0,
        "cache_creation_input_tokens": 5120,
        "cache_creation": {
          "ephemeral_5m_input_tokens": 5120,
          "ephemeral_1h_input_tokens": 0
        },
        "type": "message"
      }
    ],
    "output_tokens": 0,
    "service_tier": "standard",
    "inference_geo": "global"
  }
}
```

The `id` and token counts will differ on your own calls.